**A reply to a colleague who needs Claude receipts for an expense report**

Hi Marco,

You said that you bought Claude Pro on the web, so your invoices are available in two places. The same holds for Max and Ultra plans purchased on the web.

The first is inside Claude. Click your initials or name at the lower left, choose "Settings" from the menu, and go to Settings > Billing. Look for the Invoices section and press "View" beside the one you want to open.

Your email is the second place. Anthropic sends every invoice to the billing email address automatically, so you don't have to request them. Searching that mailbox for the subject line "Your receipt from Anthropic" brings up the earlier ones.

You also asked about showing the company's name in place of the name tied to your card. There is a checkbox for that, called "Use a different name on invoices". You'll see it in Settings > Billing when you add a payment method or update an existing one, and checking it lets you use a name other than the one on the payment method.

Set that up before your next renewal, because it can't be fixed afterward. Once an invoice has been paid, the information on it can no longer be edited. Anthropic's internal teams can't reissue a paid invoice or change the details on previous invoices either, so the ones you have already paid will keep your name.

Best,
Lena